A product manager at a nonprofit asked Claude to generate a volunteer sign-up app. The screens look right, but the app needs somewhere to accept form submissions, sign people in and save records, and her organization has nobody to set up servers. The Claude Marketplace listing for Netlify Enterprise addresses this under the heading "Add backend capabilities without infrastructure." It says five things come built in: serverless functions, edge functions, forms, identity and data storage. The stated result is that Claude-generated apps "work end to end on day one." Mapped to her project, forms would take the sign-ups, identity would handle sign-in, data storage would keep the records, and serverless or edge functions would run backend logic. According to the listing, these come with the platform and require no separate infrastructure.